Setting `auto` as a permission policy in Claude Managed Agents makes the server the first judge of every call. It considers the tool, the call's input and the session content so far, then does one of three things: runs the call, denies it, or pauses for your approval. The policy is recommended for the agent toolset (`agent_toolset_20260401`), yet neither that toolset nor an MCP toolset starts with it, so it must be written out.

```json
"default_config": { "enabled": true, "permission_policy": { "type": "auto" } }
```